Ahead of a design review, a developer at a veterinary clinic network must state what her transcript dashboard cannot show about Claude's recurring cloud jobs. The dashboard reads the Compliance API remote session list, available only to Claude Enterprise organizations, which returns cloud runs of Cowork scheduled tasks. Four limits belong on her slide:

1. **Claude Code tasks:** Most runs of Claude Code cloud scheduled tasks do not appear, though a run belonging to a project in the new projects experience can.
2. **Task management:** There is no endpoint for listing, retrieving, or deleting scheduled tasks.
3. **Change history:** A user creating, editing, or deleting a task leaves no record in the Activity Feed.
4. **Deleted tasks:** Removing a task deletes the sessions its runs started, unrecoverably through the Compliance API and without an Activity Feed entry.

Her design therefore exports needed transcripts on a regular schedule.